`client.Beta.Sessions.Events` is the Anthropic Go SDK resource (beta namespace) whose `Send` method passes an instruction to a Claude Managed Agents session. `Send` takes the context, `session.ID` and an `anthropic.BetaSessionEventSendParams`, and it returns a result and an error. The instruction is a user message event placed in the `Events` slice. Open the session's event stream before this call, since the stream delivers only events that occur after it opens.

```go
_, err = client.Beta.Sessions.Events.Send(ctx, session.ID, anthropic.BetaSessionEventSendParams{
    Events: []anthropic.BetaManagedAgentsEventParamsUnion{{
        OfUserMessage: &anthropic.BetaManagedAgentsUserMessageEventParams{
            Content: []anthropic.BetaManagedAgentsUserMessageEventParamsContentUnion{{
                OfText: &anthropic.BetaManagedAgentsTextBlockParam{
                    Text: "Review the auth module",
                },
            }},
        },
    }},
})
if err != nil {
    panic(err)
}
```